The "Singleton Hierarchy: Navigation Guide" is a Zoom Video SDK for Web reference inside the partner-built Zoom plugin, which lives in Anthropic's knowledge-work-plugins repository on GitHub. Its third practical rule is titled "Render Existing Participants on Mid-Session Join". The rule says that an app joining a Video SDK session already under way should, after joining, render the participants who are already in that session. The guide's sample code for the rule opens with the comment `// After joining, render existing participants`.